Having seen Python examples, a Unity tools programmer types `AuthenticationError` into a C# quest-dialogue editor that calls Claude, and finds that the C# SDK uses other names. Its 4xx exceptions live in the `Anthropic.Exceptions` namespace:

| Status | Class |
| --- | --- |
| 400 | `AnthropicBadRequestException` |
| 401 | `AnthropicUnauthorizedException` |
| 403 | `AnthropicForbiddenException` |
| 404 | `AnthropicNotFoundException` |
| 409 | `AnthropicConflictException` |
| 413 | `AnthropicContentTooLargeException` |
| 422 | `AnthropicUnprocessableEntityException` |
| 429 | `AnthropicRateLimitException` |

For a credential problem, the editor needs `AnthropicUnauthorizedException`; for a key that lacks permission, it needs `AnthropicForbiddenException`. `Anthropic4xxException` catches every 4xx response, so it works as the fallback. Because a class also catches its subclasses, the narrower blocks go above it:

```csharp
try
{
    await DraftDialogueAsync(); // the editor's own Claude call
}
catch (AnthropicUnauthorizedException) { ShowKeyPrompt(); }
catch (AnthropicForbiddenException) { ShowAccessNotice(); }
catch (Anthropic4xxException) { ShowRequestProblem(); }
```